**Approval rules that depend on the MCP server (Managed Agents, Rust)**

Imagine a rule that allows a tool called `search` on a server called `wiki` but on no other server. The tool name alone cannot express that rule, so a Rust client of Claude Managed Agents (beta) hands its approval check a combined name such as `wiki/search`, along with `call.input`. The server half comes from `mcp_server_name`, a field of the `AgentMcpToolUse` event, and the tool half from `call.name`:

```rust
let name = format!("{}/{}", call.mcp_server_name, call.name);
let allowed = approve(&name, &call.input); // approve is your own function
```